Setting the error flag to false might look harmless, but the Claude Messages API checks only whether both fields are present on one `tool_result` block. A block with `status` and any `is_error` value is refused. The field to keep is `status`, set to `"failed"` when the async tool's work failed. If the flag comes from an SDK helper rather than your code, construct the block by hand. The 400 message reads `` `status` and `is_error` cannot be sent together ``.